A plant nursery's care-sheet writer shows a green or amber lamp for each batch. The lamp code crashes on an amber event for a batch it never saw go green, and some lamps stay amber after the batch is over.

The batches are dynamic workflow runs in Claude Managed Agents (beta), and their status events don't follow one fixed running-then-idle sequence. The handler needs three allowances:

- A run can pause and resume more than once, with `workflow_run.status_running` and `workflow_run.status_idle` alternating.
- A run that an in-flight model request starts during a budget pause might get `workflow_run.status_idle` as its first status event, with no `status_running` before it. Create the lamp on whichever event arrives first.
- A run that ends while paused gets `workflow_run.status_ended` with no `status_running` before it. Treat that end as the end of the pause too, and clear the amber.